`anthropic.lib.credentials._auth` is the logger to quiet when the Anthropic Python SDK reports that `ANTHROPIC_API_KEY` shadows profile and federation auto-discovery. The SDK emits that notice once. It is expected whenever an API key is set, and it is harmless, including under `ant` CLI or workload-identity federation authentication. Raising the logger's level to `ERROR` hides the message.

```python
import logging

logging.getLogger("anthropic.lib.credentials._auth").setLevel(logging.ERROR)
```